# Decision guide: which spending message is Claude Code showing?

Several Claude Code messages concern money, and they come from different systems. Match the wording first, because it decides who can fix the problem.

**Does it say `spend limit reached`, in lowercase?**
You connect through a Claude apps gateway and have reached a spend cap that the gateway operator set. Requests stay blocked until the operator raises the cap, or until it resets if the cap is above $0.

**Does it say `This request exceeds your group's budget`?**
This message also comes from a Claude apps gateway, but it concerns your group's pooled budget, which is used up. It names both remedies:

```text
This request exceeds your group's budget. Ask your organization's admins to raise it, or try again after it resets on November 1 at 00:00 UTC.
```

**Does it say `spend limit unavailable`?**
The gateway could not read its spend records, so it blocked the request without checking your cap. Report it to the gateway operator if it keeps appearing.

**Does it say `Credit balance is too low`?**
There are two possible causes. Your Console organization may have run out of prepaid credits, or Claude Code may be sending requests with a Console API key when you intended to use your subscription. A variant reads `Credit balance too low · Add funds: https://platform.claude.com/settings/billing`.

**Does it say `Could not update your spend limit: <reason from the server>`?**
You tried to change a spend limit and the server rejected the change. Pick a value that satisfies the stated reason, such as a lower amount. Should the change keep failing, make it in the browser from your claude.ai billing settings.